Three tools, named `findCare`, `searchProviderByName` and `bookAppointment`, appear together on one page of the Claude marketplace. They belong to the plugin for finding in-network doctors, seeing ratings from real patients and booking appointments instantly within Claude. That plugin is Zocdoc, and these are the tools its listing shows.